**The worker: its duties and its operator**

Of the two environment types in Claude Managed Agents (beta), only the self-hosted sandbox involves a worker. In a cloud environment, tools and code run in a sandbox that Anthropic manages. In a self-hosted sandbox, they run on infrastructure that you supply, and the worker is the program you run there to execute them. The sandbox in both cases is an isolated workspace, such as a container, for commands and files.

The worker acts but does not decide. Claude, running on Anthropic's side, determines the next tool call. The worker performs the bash and file calls on your machines and reports every result back. Serving custom tools is an optional extra role. It also keeps memory current: memory stores are downloaded to `/mnt/memory/` and synced by the worker, at the same path where Anthropic mounts them in a cloud environment. That local copy is not the only one, since memory stores and skills reach Anthropic under both options.

Running a worker makes you an operator. It authenticates with an environment key, and that key, the worker hosts and their hardening are your responsibility. So are file mounting, GitHub repository mounting and the sandbox lifecycle. Anthropic manages those three in a cloud environment, which leaves you nothing to operate.

Two details differ on Claude Platform on AWS and Claude Models on Google Cloud (Anthropic managed). There, the worker uses the platform's credentials in place of an environment key, and memory stores are usable only by sessions in a cloud environment.